An online pottery-class marketplace depends on a hosted login service that has no way to verify ES256 signatures, so every Claude account login bounces. Replacing the service would take weeks.

Sign in with Claude (a Beta Service; behavior can change) lets the app use RS256 for its ID tokens in place of the default ES256, which fits exactly this case. The person making the change needs the Admin role in the Claude Console organization.

1. Open the app from the OAuth apps page, https://platform.claude.com/customers/oauth-apps.
2. Go to the **Settings** tab.
3. Set **ID token signing algorithm** to **RS256**.
4. Click **Save changes**.

The change takes effect within 2 minutes. If the marketplace later moves to a service that verifies ES256, setting **ID token signing algorithm** to **ES256** switches the app back.